**The Design Philosophy in the canvas-design Skill**

Anthropic's anthropics/skills repository on GitHub includes canvas-design, a skill (a folder of instructions that Claude loads for a specialized task) for making posters, art and other static pieces. Its first stage has Claude write a design philosophy, a kind of manifesto for an art movement, which is later expressed visually. Six essential principles govern that text.

1. **Visual philosophy.** The philosophy is an aesthetic worldview to be expressed through design.
2. **Minimal text.** It always emphasizes that text is sparse, essential-only, never lengthy, and integrated as a visual element.
3. **Spatial expression.** Ideas communicate through space, form, color and composition, not through paragraphs.
4. **Artistic freedom.** The next Claude interprets the philosophy visually, so the text must provide creative room.
5. **Pure design.** The aim, in the skill's words, is "making ART OBJECTS, not documents with decoration."
6. **Expert craftsmanship.** The philosophy repeatedly emphasizes that the final work must look meticulously crafted and labored over with care by someone at the top of their field.

The skill also fixes the shape of the document. Claude is told to write 4-6 paragraphs of poetic design philosophy that bring the core vision together, to avoid repeating the same points, and to output the result as a .md file. The text stays generic: it does not mention the intention of the art, and it reads as if it could be used anywhere.